Take one Claude model, one effort level and one thinking setting, and run them together on an eval while hunting for lower latency on a Claude API workload: the measured search (the staged comparison of many latency changes) calls that trio a configuration. Now take several of the other changes, each already measured once, turn them on as a group and test the group on the top-performing trios. Such a group is called a combination.